**Q: The workflow hardening check passed on my new claude-agent-sdk-typescript workflow, so my Claude job is definitely set up correctly, right?**

Not necessarily. In anthropics/claude-agent-sdk-typescript, `.github/workflows/workflow-hardening.yml` looks at jobs that run the Claude Code action or mention `ANTHROPIC_FEDERATION_RULE_ID`. It fails when such a job breaks the egress-firewall runner protection (`runs-on: ubuntu-24.04-firewall`) or the auto permission mode protection (`--permission-mode auto` in `claude_args`). The check cannot see a job that calls Claude another way, so a job of that kind could break a protection without causing a failure. The repository's CLAUDE.md therefore says to check new workflows by hand too.